A screenshot, diagram, or report produced during a Claude Code session can be handed over to the Claude app, optionally with a caption. This works from the desktop app, with Remote Control, or in a cloud session, and in the latter two cases Anthropic-hosted infrastructure carries the files. Most sessions on third-party providers have the capability turned off. Claude makes the delivery with the built-in `SendUserFile` tool.